A computer science student is building a command-line study helper in Rust for a class project. He has decided it should ask Claude questions, but he doesn't know which package to add to his project or what command brings it in.

The package he needs is the Rust SDK for the Claude API, which Anthropic released in public beta on December 16, 2026. It is published on crates.io, the registry for Rust packages, and the first step is to install it with Cargo:

```
cargo add anthropic
```

That one command adds the `anthropic` crate to his project. From there he can write code against the Claude API with typed requests and responses. Because the SDK is a beta, minor releases before version 1.0 may include breaking changes.